**A field guide to the SDK entry points for self-hosted tools**

TypeScript developers who serve a self-hosted Claude Managed Agents environment, where tools run in a container they control, meet three entry points. They differ in who claims work and in which tools get served.

**`.run()` for an always-on process.** Import `EnvironmentWorker` from `@anthropic-ai/sdk/helpers/beta/environments`. The environment key, generated in the Console, authenticates the client as `authToken` and is given again to the worker, whose `signal` comes from an `AbortController` named `ctrl` here.

```typescript
const client = new Anthropic({ authToken: environmentKey });
const ctrl = new AbortController();

await new EnvironmentWorker({
  client,
  environmentId,
  environmentKey,
  workdir: "/workspace",
  signal: ctrl.signal
}).run();
```

**`.handleItem()` for a per-session sandbox.** This method, `handle_item()` in Python, services one already-claimed work item. It is the piece that lets the `ant` CLI poller coexist with memory stores, which the CLI worker cannot mount. `ant beta:worker poll --on-work` remains on the host, and the SDK method runs inside the sandbox where `ant beta:worker run --workdir <dir>` would normally be the entrypoint. Memory stores require Linux or macOS and a writable `/mnt/memory`. Windows will not do, as memory files are opened with `O_NOFOLLOW`.

**`tool_runner()` for a different toolset.** `EnvironmentWorker` serves the built-in tools by default. Adding or replacing tools means using this lower-level runner and passing it tools produced by `betaAgentToolset(env)` (`beta_agent_toolset(env)` in Python) from an `AgentToolContext(workdir=, client=, session_id=)`. Whichever SDK serves a custom tool must be upgraded first, before `auto` or `always_ask` is set on that tool.